The list of custom tool declarations on a Claude Managed Agents (beta) agent should cover only the MCP tools you intend the agent to use, since each declared tool's name, description, and results enter the model's context as untrusted input. In Python, filter the server's listing before passing it through `to_custom_tool`, your function that maps an MCP tool to a declaration:

```python
WANTED = {"get_order_status", "list_shipments"}
listed = await mcp_session.list_tools()
custom_tools = [
    to_custom_tool(tool) for tool in listed.tools if tool.name in WANTED
]
```